"Is round three finished or not?" asks a teammate looking at the progress page for a veterinary appointment-reminder bot. The number on screen looks final, but only part of the eval set has run, and she had to scroll past several long diffs to find it.

The Claude API hillclimb workflow, which tests variants in rounds, has defaults for pages built in addition to the builder's `report.html`, and they address both complaints. A round still in progress carries a label in the form `N/M cases`, so 18 completed cases out of 40 reads `18/40 cases`. Anything long is collapsed by default. The page is also rebuilt in place after each step or round finishes, with no new file per step, so the teammate reopens the same `.html` file each time. The developer can adapt these defaults to the data and to what the user wants.